**Using the OneSignal plugin: suggested prompts**

The OneSignal plugin for Claude Code is used by describing a goal after installation, and Claude picks the right skill from `setup`, `credentials` and `verify`. Its marketplace listing suggests five prompts to try: "Set up OneSignal in this app", "Add push notifications to my Expo app", "Upload my APNs .p8 key to OneSignal", "Why isn't my Android push delivering?" and "Send me a test notification and confirm it arrived".